Detect is the first stage of the fraud-detection skill in Anthropic's Claude for Healthcare plugin. It consists of 22 deterministic detectors, numbered D1–D22, and it makes zero model calls. The detectors catch what rule engines catch: NCCI PTP/MUE edits (National Correct Coding Initiative procedure-to-procedure and medically unlikely edits), OIG and state exclusions, impossible days, global-period unbundling, opt-out billing and TPL (third-party liability). Findings from the gray-area detectors then move on to a model-based Adjudicate stage.